**OpenTelemetry tracing: SDK spans and API spans**

OpenTelemetry tracing for Claude has two kinds of spans. SDK spans are emitted in the application by the SDKs and are in beta on the Claude API, Claude Platform on AWS, Amazon Bedrock, Google Cloud Vertex AI and Microsoft Foundry. API spans, which use destinations, cover the Messages API and Managed Agents and are in beta only on the Claude API and Claude Platform on AWS. Destinations are added through the Admin API or the Console. On Claude Platform on AWS, they are added through Amazon's gateway with SigV4 and IAM, or the Console.